**I'm fairly new to OAuth. People click to sign in to our connector and the browser lands on a tunnel address that never loads. It's an MCP tunnel in Claude Enterprise. Is the tunnel down?**

This symptom points to the sign-in URL. Members' browsers open that URL, so it has to be one that they can reach. Choose how Claude finds the OAuth endpoints, and use that method to supply a reachable sign-in URL. If your method is a Tunnel OAuth configuration, enter the sign-in URL in the **Authorization endpoint** field, which replaces the tunnel address that members couldn't load.